A build engineer runs Claude Code without a person at the keyboard and has set the startup wait for tool servers to zero. She still measures a brief pause on the first turn and wants to know where it comes from.

Claude Code 2.1.284 changed the non-interactive first turn so that it still waits up to 2s for certain MCP servers, the servers that supply extra tools, while they are connecting. This holds even when `CLAUDE_CODE_MCP_STARTUP_WAIT_MS` is `0`.

The wait covers MCP servers that are named in one of two ways: by `--allowedTools`, or by an `mcp_tool` hook. Her job names an MCP server through `--allowedTools`, so the first turn may hold for that server. The 2s figure is an upper limit on the wait.